### Describing a tool's input without writing JSON Schema

"I've always hand-written schemas for Claude tools. For a `send_email` tool in the Go SDK's beta tool runner, how do I say it takes a recipient, and that the recipient is mandatory?"

Declare a struct and let its tags carry that information:

```go
type SendEmailInput struct {
    To string `json:"to" jsonschema:"required"`
}
```

The `json:"to"` tag names the field `to`, and `jsonschema:"required"` marks it as required. `toolrunner.NewBetaToolFromJSONSchema` generates the schema from these tags, so there is no schema to write by hand. Use the struct as the handler's input type, as in `func(ctx context.Context, input SendEmailInput)`, and read the recipient from `input.To`, for instance when checking approval before the message is sent.